**Q: Switched Claude Code to logging raw API bodies to a folder. Now the events have no `body`. Where did it go?**

It's on disk. With `OTEL_LOG_RAW_API_BODIES=file:<dir>` (file mode), the `claude_code.api_request_body` OpenTelemetry event doesn't carry the inline `body` attribute. It emits `body_ref` instead, the absolute path to a file named `<dir>/<uuid>.request.json`. Open that path to read the request body.

The file holds the untruncated body, which is the advantage over inline mode (`OTEL_LOG_RAW_API_BODIES=1`), where `body` is cut at the content limit of 60 KB by default. The two attributes are tied to their modes: `body` only appears inline, and `body_ref` only appears in file mode.